**Bearer secret values for the self-hosted Agent Proxy**

A bearer secret value is the whole header value, prefix included, such as `Bearer ` followed by the token. Claude Code's self-hosted Agent Proxy removes trailing newlines from any secret value and reads everything else exactly as stored. For that reason, each value kept on the proxy's side must already be in the format that its credential type needs. For a bearer credential, the stored text looks like this:

```text
Bearer <token>
```